**Changing what a role grants in Claude Enterprise: settings, not code**

To adjust a role that your Claude Enterprise organization defined, an administrator works in claude.ai organization settings, since no Admin API request can edit it. Code can still inspect the result: `GET /v1/organizations/rbac_roles` returns the roles, and `GET /v1/organizations/rbac_roles/{rbac_role_id}/permissions` returns what one of them grants. These roles are called custom roles. The API's access to them is read-only, and the endpoints that read them exist only for Claude Enterprise organizations.